Claude's vision capability, meaning image input, is always on in two APIs: the Messages API and Claude Managed Agents. Since the feature is permanently active, a developer has no activation step to perform before using it. In a Messages API request, the work consists of supplying the picture as an `image` content block. Platform rules still apply, and Amazon Bedrock, for example, takes base64 sources only.